**Q: A colleague told me that with /create-viz you get static matplotlib charts unless you ask for something interactive, and then it switches to plotly. Correct?**

A: Your colleague has it right. In Anthropic's Data Analyst plugin, the create-viz skill names matplotlib with seaborn as its default choice and describes that pair of Python libraries as best for static, publication-quality charts. It names plotly as best for interactive charts or for cases where the user requests interactivity. According to the skill's tips, the way to get a chart with hover, zoom and filter is to mention "interactive" in your request, which points Claude to plotly instead of the default libraries.